**How to run Binder Gauntlet's GPU steps on a Slurm cluster**

Binder Gauntlet, from Anthropic's anthropics/life-sciences repository, designs and checks miniprotein binders with Claude Code driving the loop. These steps cover its Route B on Slurm, where each GPU step is submitted as a batch job.

**First, prove your tool file.** Complete Route A, the single-GPU route, once. The cluster README advises this so that `TOOLS.md`, which describes how each tool is called, is known to work before the cluster brings its own unknowns.

**Choose where to work.** Start Claude Code on a login node, in a working folder on the filesystem that the compute nodes share. Inputs and outputs already live there, so nothing has to be copied. Install the design tools in an environment or container that the compute nodes can activate.

**Record your site's settings.** Add the partition, any extra `sbatch` options and the activation line to `TOOLS.md`.

**Let the session write and submit each step.** For every GPU step it writes a short batch script under `jobs/`. The script activates the environment on its first line, writes its log beside itself, and names:

- the partition
- `--gres=gpu:<n>`
- `--cpus-per-task`
- `--mem`
- `--time`
- whatever account or QoS options the site requires

Submission uses `sbatch --wait`, which makes the command return when the step ends. Check the `--gres` spelling and the time format against what your site expects.

**Check on jobs.** Two commands give a job's status and the reason for a failure:

```bash
squeue -u $USER
sacct -j <id> --format=State,Elapsed,MaxRSS
```